A subtitling studio has house rules for line length, timing and speaker labels. Its developer has pasted the same long set of directions into three agents, one each for films, documentaries and trailers, and the copies have already drifted apart.

Skills in Claude Managed Agents (beta, with the beta header `managed-agents-2026-04-01`) suit this case. A skill is reusable, filesystem-based expertise that is attached to an agent for a domain-specific workflow, and subtitling to a house style is such a workflow. The developer captures the studio's method once as a skill, then attaches it to each of the three agents in place of the pasted text. Skills address what the agent knows how to do. Which of its tool calls can run is a separate matter, set through permission policies.